A C# developer on Claude SDK 12.44.0 or later who wants to try an Agent Skills feature that is in beta has to supply that feature's beta name. The place for it is the beta namespace, `client.Beta.Skills`, which on these releases no longer sends `skills-2025-10-02`. C# takes the names through `Betas`, as does Go. Java code uses `.addBeta()`, and Rust code uses `.add_beta()`. In the general spelling, used for example on Ruby SDK 1.67.0 with `client.beta.skills`, the argument is `betas`.